**What a managed source does in Claude Desktop**

A managed source is an administrator-deployed configuration location for Claude Desktop, such as a macOS profile, Windows registry policy, or the Linux managed settings file. Once it sets any key other than app-behavior keys, three things follow: the managed configuration takes effect, the in-app configuration window becomes read-only, and values authored locally in `configLibrary/` are ignored.